Which hosts have no place in an older configuration of self-hosted Claude Managed Agents during a rollback? If the deployment uses workload authorization grants (beta), the answer covers every authorization server's host and every host that a `wag` vault credential points to. Keep both groups out of two places in the old release: its `mcp` lists and `CMA_MCP__ALLOWED_HOSTNAMES`.